Custom instructions are Claude Tag's standing guidance for Claude in Slack. Each scope (all of **Slack**, one workspace or one channel) can carry its own text, and Claude reads it in every session there. Team conventions and the place where tickets get filed are typical content. The text is read ahead of the conversation and takes priority in practice, but it is guidance and isn't an enforced guardrail. Blocking an action is a job for access controls.